Some MCP connectors require users to sign in. When a connector like that is escalated to Verified review for the Claude directory, where Anthropic's reviewers functionally test each tool, its author should expect an email. A reviewer writes to the author and asks for test access. The email applies under two conditions together: the listing is in Verified review, and the connector needs sign-in.